People from another company can have Claude Tag work with your connectors and repositories in a Slack Connect channel, the kind of channel your workspace shares with them, provided Claude answers there and those resources come from a bundle that applies. Sharing the channel doesn't switch off what was attached to it earlier, and attaching later works too, no matter which person did it. This is the rule for a bundle attached directly to the channel, which is left out only when it's set to apply just in channels with guests.